**Q: I'm building a search-only subagent for Claude Code on macOS. If I put Grep in its tool list, does it actually get Grep, and does that change the main conversation?**

It gets Grep as long as its `tools` field leaves out `Bash`. On macOS, Linux, and WSL, Claude Code omits Glob and Grep by default, but a subagent that lists `Glob` or `Grep` in `tools` and doesn't list `Bash` gets back the tools it listed.

Normally that applies to the subagent alone, and the main conversation is unchanged. The exception is when the subagent runs as the main session agent, through the `--agent` flag or the `agent` setting. Then the listed tools return for the whole session.